A finance lead at a fast-growing app sees the monthly bill for AI calls rising with every new user and asks whether the biggest model is needed for every message. BrainLogic's approach with Zapia, its assistant for Latin American messaging apps, offers one answer. Zapia used Claude Haiku, which Anthropic's case study describes as the smallest and fastest model in the Claude family, for most of its traffic, giving quick responses while controlling costs. BrainLogic's CTO, Nicolás Loeff, explained: "The smaller models like Haiku handle almost 99% of the traffic." He added: "We spend a lot of energy trying to handle as much traffic as possible in each layer to control costs."